**Q: I'm trying to gauge scale. Someone told me Athena Intelligence's customers run upwards of ten thousand automated workflows a week. Does that hold up?**

Yes, that matches the reported figure. Anthropic's case study on Athena Intelligence says the company's customers collectively run more than 10,000 autonomous workflows every week. It gives a monthly output measure as well: over 100,000 assets are created or edited each month across customers, including email, pptx, xlsx and docx files. Both numbers are totals for Athena's whole customer base and do not describe a single client. Athena is a startup pairing an AI-native workspace with an autonomous agent, and Claude powers the vast majority of the autonomous work on its platform.